A site monitor finds two records in which the clinician doubted that the study product was to blame. In one, the event came long after dosing and the participant's disease could explain it. In the other, the clinician dismissed any link but wrote down no other cause. She needs to know how these differ.

The five-category example scale in the NIH/FDA protocol template of the clinical-trial-protocol skill (Anthropic's anthropics/healthcare repository) separates them. **Unlikely to be related** fits an event whose timing relative to administration makes causation improbable and for which other drugs, chemicals or underlying disease provide plausible explanations. The first record matches this. **Not Related** means the adverse event is completely independent of administration, and/or evidence exists that it is definitely related to another etiology. The clinician must document an alternative, definitive etiology, which the second record lacks.